**Memory Stores in Claude Managed Agents: same beta header as the rest?**

*My HTTP client sends `managed-agents-2026-04-01` on all Managed Agents requests. I assumed the memory store endpoints are covered by it too, since they're part of the same product. Correct?*

No, Memory Stores have a beta header of their own. In the Managed Agents beta on the Claude API, `agent-memory-2026-07-22` is the value that enables Memory Stores, and on memory store endpoints it replaces `managed-agents-2026-04-01`. It is a substitution, so your client should send this value alone for those endpoints:

```
anthropic-beta: agent-memory-2026-07-22
```

Keep `managed-agents-2026-04-01` for agents, environments, sessions and the other resources it enables. With an Anthropic SDK, calls under `client.beta.memory_stores.*` get the memory header automatically.